**Showing Claude's reasoning as it streams**

An application that wants people to see how Claude arrived at an answer can stream a summary of Claude's thinking and then the answer itself. Thinking is the reasoning that Claude can do on a problem before it replies. With streaming thinking summaries on the Claude API, a condensed account of that reasoning reaches the client as part of the same streamed response that carries the final text.

The feature is switched on in the Messages API request. The `thinking` field takes a `display` setting, and the value `"summarized"` asks for the summary. In the Python SDK the argument looks like this:

```python
thinking={"type": "adaptive", "display": "summarized"}
```

A streamed response is made of content blocks, and each block announces itself with a `content_block_start` event. The event's `content_block.type` names the kind of block, for example `thinking` or `text`, and a program can print that value as a heading. When Claude does think, the `thinking` block with the summary appears first and the `text` block with the answer follows.

That order is the usual picture, but the first block is not guaranteed. Under adaptive thinking, Claude may skip thinking on a request altogether, and in that case the stream opens directly with text. A display that waits for a summary before it shows anything else would mishandle such a response, so the interface should react to whichever block starts.